`awaySummaryEnabled` is a Boolean Claude Code setting for the session recap, a single line that appears when you come back to the terminal after a few minutes away. With `true` you see the recap, and with `false` Claude Code shows none. The key can go in a user, project, local or managed settings file. It is unset by default, which leaves the recap on. In non-interactive mode Claude Code never shows the recap.